`each_streaming` is the method for streaming from a tool runner in Claude's Ruby SDK. Call it on a runner created with `client.beta.messages.tool_runner(...)`, the beta helper that automates tool calls. Its block receives a stream, and `stream.each` yields the events. `Anthropic::Streaming::TextEvent` exposes `event.text`, while `Anthropic::Streaming::InputJsonEvent` exposes `event.partial_json`.

```ruby
runner.each_streaming do |stream|
  stream.each do |event|
    case event
    when Anthropic::Streaming::TextEvent
      print event.text
    when Anthropic::Streaming::InputJsonEvent
      print event.partial_json
    end
  end
  puts
end
```